Allergen icons on a restaurant group's menus still use the old set, a week after the developer corrected the menu-formatting agent. The correction works when that agent is tried alone, but neither the nightly script nor the head agent's batch jobs reflect it.

In Claude Managed Agents (beta), `agents.update()` creates a new version under the same ID, and two kinds of pinned reference stay behind. The nightly script names a version in its code, so that value must be changed to the new version. The head agent lists the formatter in `workflows.predefined_agents`, and such an entry stays at its listed version; `subagents.predefined_agents` behaves the same way.

The second fix is an update to the head agent that sends the list again, naming the formatter's new version or no version. Sessions created earlier keep the version they started with, so testing needs a new session.